A fast mode price is a starting figure and not always the final rate. Fast mode gives Claude up to 2.5x higher output tokens per second at a premium, and two kinds of modifier are applied on top: the prompt caching multipliers for cache writes and reads, and the 1.1x data residency multiplier for US-only inference. Claude Opus 5.5 in fast mode lists at $8 input and $40 output per million tokens. With US-only inference on the Claude API, those rates become $8.80 and $44.